Code intelligence for PHP in Claude Code can come from a language server built for that language. Intelephense fills this role, and the marketplace listing that offers it describes it as high-performance. The Claude marketplace plugin that integrates Intelephense into Claude Code is named PHP LSP.